**Questions and answers on Solve Intelligence and Blitzy in "Building Products on Claude Opus 4.7"**

*Which fields does this Anthropic webinar cover?*
It covers two: intellectual property and the full software development lifecycle. Across those domains, the webinar shows how the companies Solve Intelligence and Blitzy use Claude to power the AI experiences inside their products.

*Does it show the products themselves?*
Yes, the session includes two live product demos. Solve Intelligence and Blitzy demonstrate the way Claude was integrated into their products, and Anthropic says they do so "with real workflows and real results."

*Is it only about successes?*
No. Although the full title calls the webinar a customer success story, one of its three listed topics is "Honest lessons learned." Under that heading, the two teams discuss the things that did not work at first and the things that surprised them while building on Claude.

*What do the teams say about their own choices?*
They point out which design decisions made the biggest difference. They also share their view of what makes the model capable for the use cases they serve, along with the challenges they worked through.

*How do the demos and the lessons relate?*
The same two companies deliver both. In the demos they show their Claude integrations running, and in the lessons they reflect on their experience of building with Claude in production.